A school office manager asks Claude for a parent newsletter, then selects the reply, pastes it into a blank document and saves it by hand. She does the same for a list of bus routes that she needs as a data file. She has heard that Claude can't write to her folders in a quick conversation, so she never asked for a file.

She can ask for one. Each Chat conversation in Claude Desktop on third-party (3P) has its own scratch directory, a working directory where Claude can create and edit files. These can be documents, data files or HTML artifacts, and Claude offers them to her for download or preview.

In practice she asks for the newsletter as a document, previews it, requests changes and downloads the result. The directory is per conversation, so a new chat gets a separate one.